**Half our services reach Claude through a cloud provider rather than Anthropic directly. Do we lose schema-enforced tool inputs there?**

Not on the AWS, Google Cloud or Microsoft offerings listed here. Strict tool use, where `strict: true` on a tool definition makes Claude's tool inputs follow your JSON Schema, is offered with stable status on the Claude API and on six other platforms. AWS accounts for three: Amazon Bedrock, Amazon Bedrock (bedrock-runtime) and Claude Platform on AWS. Google Cloud accounts for two: Claude Models on Google Cloud (Anthropic managed) and Claude Models on Google Cloud (Google managed). The sixth is Microsoft Foundry. For these platforms, the Messages API lists the feature as available for all models.